Claude-powered agents can be built from records of desktop activity. One such approach begins with desktop traces gathered on an opt-in basis, converts them into specifications, puts those specs through review, and runs the reviewed specs as agents on Claude. The company working this way is Tsukumo Labs Inc., whose Code with Claude session description set out the path from opt-in trace to reviewed spec to running agent.